**Why `nullable` has to go**

`nullable` isn't part of JSON Schema, which makes it one of the nonstandard keywords to remove or replace before moving to Claude Opus 5.6. When a schema is used for structured outputs or strict tool use, Claude Opus 5.6 answers most such keywords with a 400 error. That a keyword was accepted by Claude Opus 5.5 says nothing about whether the newer model allows it.